**My plan is to use one set of fallback models for the first turns of a message thread and a different set later. A teammate says `fallbacks` is frozen once the thread exists. Who's right?**

You are, with one condition. Server-side fallback lets another model answer a request, and it is available with message threads (beta) on the Claude API. The value of `fallbacks` can change between requests of the same thread, so switching sets midway is allowed.

What gets fixed at creation is whether the parameter is present. Send `fallbacks` on every request of the thread, or on none of them. A continue request that adds it to a thread created without it, or drops it from a thread created with it, returns a 400 error with the code `thread_fingerprint_mismatch`.